*I've seen both 128K and 300K quoted as Claude Haiku 5.5's output limit. Which one is wrong?*

Neither; they describe different APIs. The 128K token figure is the limit on the synchronous Messages API. The 300K token figure is a beta capability of the Message Batches API, and it requires this beta header:

```
output-300k-2026-03-24
```

To go past 128K output tokens on Claude Haiku 5.5, you need both conditions: a batch request and the header.

That header also enables up to 300k output tokens in batches on Claude Opus 5.5, Claude Opus 5, Claude Opus 4.8, Claude Opus 4.7, Claude Opus 4.6, Claude Sonnet 5.5, Claude Sonnet 5, and Claude Sonnet 4.6.